**Q: I came across something called Skill Creator on claude.com. What is it, and is it a separate app?**

Skill Creator is listed as a plugin in the Claude marketplace, at claude.com/marketplace/plugins/skill-creator, and the listing carries an "Add to Claude" link. Its description names three jobs. It creates new skills, it improves skills that already exist, and it measures skill performance. The plugin therefore covers a skill at more than one stage: when it is first made, when it is being revised, and when someone wants to know how well it performs. Someone who already has a skill can use the plugin too, since improvement and measurement are part of its stated purpose alongside creation.